The Windows message loop is a mandatory part of a Zoom Video SDK program on Windows, according to the session join example in the partner-built Zoom plugin for Claude. Without it, the example warns, the SDK's callbacks never fire. The loop continues until the global flag `g_exit` becomes true. Each pass removes all pending messages with `PeekMessage`, hands each one to `TranslateMessage` and `DispatchMessage`, and then calls `Sleep(10)`.

```cpp
while (!g_exit) {
    MSG msg;
    while (PeekMessage(&msg, NULL, 0, 0, PM_REMOVE)) {
        TranslateMessage(&msg);
        DispatchMessage(&msg);
    }
    Sleep(10);
}
```